# Decision guide: has an escape occurred, or is it only possible?

The nonconformance report (NCR) contract, version 4, in the claude-for-manufacturing plugin uses "escape" for suspect parts reaching a customer. The answer comes from containment, the list of where the parts are and whether each location was verified (`checked`).

**Does containment place parts at or past a customer?** If it does, `escape_occurred` is true, and both `affected_customers` and `escape_detected_at` become required. That timestamp marks when containment first placed parts at or past a customer. It differs from `found_at`, the time the defect was found, and it opens the escape-to-RFQ (request for quote) window of Chain 5, supplier escape to alternate source.

**If not, is `escape_occurred` false only because a customer location is `checked: false`?** Then look at whether shipment is plausible. The contract names three kinds of evidence: orders for the suspect parts promised before today, a shipped or partly fulfilled status, and a customer named on the NCR. With such evidence, `escape_possible` is true and `verify_shipment_action` must name the check that settles the question. `escape_occurred` remains false and `escape_detected_at` remains null, since nothing yet places parts at a customer. Unchecked does not mean "no escape", and the contract warns that silence on a plausible escape is how a contractual clock runs out unnoticed.

**Is either flag true?** Then `notification_drafted` is required. For a merely possible escape the draft is conditional and says it goes only if the shipment check finds parts shipped. `notification_deadline` holds the contractual clock, often 24–48 hours. The draft chains straight off containment so that nobody has to remember it under time pressure; in the contract's words, "Missing that window is a bigger problem than the defect."